**If I only pass my agent's ID when creating a session, which version do I get? I'd like to stay on an older one for now.**

A bare ID gives you the newest version. When the `agent` parameter of `POST /v1/sessions` (Managed Agents, in the beta Claude API) is a plain string, the session is pinned to that agent's latest version:

```json
{
  "agent": "YOUR_AGENT_ID",
  "environment_id": "YOUR_ENVIRONMENT_ID"
}
```

Staying on an older version takes the object form instead. Pass `agent` as an object that specifies both the id and the version, and the session uses that specific version. The string is the short form for people who want the most recent version of the agent.